A public body, such as a government agency, applies for Enterprise Frontier Safeguards (beta) with a shorter set of details. It adds a government web page that names it and can skip the finance figure, the majority owner and the registration details. The registration exception doesn't extend to a separate legal entity or to a government-owned or controlled lab, enterprise or fund. If Anthropic's Verification Portal asks a government agency for a business check, the agency should ask its account team or contact support before starting it.